**`plugins.shares.list` in the Anthropic TypeScript SDK**

`client.beta.organization.plugins.shares.list(pluginID, { ...params })` lists the shares of one organization plugin. It is part of the SDK's beta namespace and accepts the plugin's ID followed by a params object. The underlying request is GET /v1/organizations/plugins/{plugin_id}/shares, and the return type is `BetaPluginSharesPageCursor`.

```ts
// GET /v1/organizations/plugins/{plugin_id}/shares -> BetaPluginSharesPageCursor
await client.beta.organization.plugins.shares.list(pluginID, { ...params });
```